Blank cells fill the ports and methods columns of a dashboard that a bike-sharing operator built to track website rules for Claude in Slack. The developer labels them "nothing matches", which gets the meaning backwards.

The data comes from Claude Tag rule events in the Activity Feed, `ccr_agent_proxy_rule_created` and `ccr_agent_proxy_rule_updated`. Their `ports` and `methods` fields hold a domain entry's ports and methods, and a field is empty if the entry matches all of them. The right label is "all". When a long list of ports was cut, `ports_truncated` is `true`, so that cell should be marked as partial.

One exception applies: for an organization that uses a customer-managed encryption key, or couldn't be checked for one, fields such as `methods` are empty whatever the change was. Events are recorded while the Compliance API is on, and the Claude Tag API is in beta for Claude Enterprise organizations only.